**Lab notebook: a day spent debugging a grader**

These illustrative notes cover a small trial of an eval for a report generator on the Claude API. The grader is the function that turns each model output into a score.

*Morning.* Pulled a handful of outputs marked wrong and read them by hand. Three of twelve were acceptable reports that the grader had rejected. The working tolerance for grader errors is roughly one in ten, and this exceeds it. The full pass is on hold until the grader is fixed. Running now would partly measure which prompt variant happens to suit the grader's blind spots.

*Midday.* All three rejected reports were long, and the grader turned out to cut its input short. Truncation is a defect in the grader, as are timing out and crashing. Built a test from the longest report that the model might plausibly produce and removed the cutoff.

*Early afternoon.* That long test report now crashed the grader, and the runner recorded the case as a fail. Changed the handling so that a grader crash is written as:

```
status: error
```

The fault lies in the grader, so it must not count as a model failure. Fixed the crash itself afterwards and reran the long report successfully.

*Late afternoon.* Sent one saved output through the grader twice and got two different scores. That is grader variance: noise from the scoring step, stacked on top of the variation in the model's own outputs. Since the grader is not deterministic, the variance will be measured over the saved outputs and reported with the results.